**MCP toolset or custom tool: the rule of thumb in Claude Managed Agents**

An MCP toolset, which connects a Claude Managed Agents agent to an external Model Context Protocol server, will work when the service is reachable over the public internet with a bearer token. A custom tool is the right choice instead when the service is only reachable from inside your own network. The rule of thumb therefore turns on where the service can be reached from and how it authenticates.